Multiplying tokens by rates keeps coming up short for a sports-statistics agent. It looks up match results online and runs scripts to compute averages, and the developer's homemade calculation only accounts for Claude's input and output tokens.

Some charges aren't token charges, and the Usage and Cost Analytics API reports them separately. When `GET /v1/organizations/analytics/cost` is grouped by `cost_type`, web search, code execution and session usage come back as their own rows:

```
GET /v1/organizations/analytics/cost
  ?group_by[]=model
  &group_by[]=cost_type
  &group_by[]=token_type
  &starting_at=<UTC midnight>
  &ending_at=<UTC midnight>
```

He looks for the `cost_type` values `web_search`, `code_execution` and `session_usage`, and includes their `amount` values, which are in cents, in his total. Reading these rows requires an organization credential for the API. Individual accounts don't have one.